**If I edit earlier history in a Claude Haiku 5.5 conversation and that invalidates a thinking block, I'll get a 400, right?**

Not always. Claude Haiku 5.5 thinking blocks, which carry the model's reasoning, are subject to a prefix check: a block stays valid only while the `system` prompt, the `tools`, and all earlier messages sent before it are unchanged. A Messages API request that fails this check might return a 400 error, or it might not. Catching 400s therefore covers only one of the two outcomes, and the absence of an error doesn't show that the check passed. Write your code to identify and handle both cases, and keep conversations append-only so that what precedes each block stays the same.